Tomasz teaches history to adult learners in the evening. When an AI suggests discussion questions, he replies "no, try again" until something passable appears, and the later attempts are seldom better than the first.

Lesson 4 of Claude Academy's AI Fluency for Educators course teaches a different habit, the Description-Discernment loop. It pairs two of the course's 4Ds: telling the AI what is needed (Description) and evaluating what comes back (Discernment). The loop refines teaching materials through iteration. The educator does not merely accept or reject a suggestion but explains why it works or doesn't work for their specific students. Tomasz might write, "The second question works because my students can draw on their jobs. The first assumes reading that most of them haven't finished by class time." He then evaluates the revision and explains his judgment again.